**We're moving our index to 256 dimensions. Some Voyage AI vectors are in the database today and new ones arrive daily. Same procedure for both?**

They take different routes. Both rely on the vectors being Matryoshka embeddings, which pack coarse-to-fine representations into one vector and come from Voyage AI models with multiple output dimensions, such as `voyage-code-4`.

For text you haven't embedded yet, ask the API for the shorter size by passing `output_dimension=256`.

For vectors sitting in your database, do the shortening yourself in two steps. First keep the leading 256 dimensions and drop the rest. Then normalize each vector again, which in practice means dividing it by its Euclidean norm so that it returns to length 1. The second step is part of the procedure, so include it in your migration script.